**skill-creator's default assumption about Claude**

The skill-creator skill in Anthropic's financial-services repository tells authors to begin from a default assumption: "Claude is already very smart." A skill should therefore add only context that Claude doesn't already have. The guide asks authors to challenge each piece of information with two questions, "Does Claude really need this explanation?" and "Does this paragraph justify its token cost?" It also favors concise examples over verbose explanations.